`session.status_idle` events in Claude Managed Agents (beta) carry a `stop_reason`, and its `type` decides what the client does next. At `requires_action`, a call waits on the client, the turn is unfinished, and reading continues. A simple async tools client in Python leaves its loop on any other stop reason, or on `session.status_terminated`:

```python
for event in stream:
    match event.type:
        case "session.status_idle":
            if event.stop_reason.type != "requires_action":
                print(f"Session idle: {event.stop_reason.type}")
                break
        case "session.status_terminated":
            break
```

A printed `end_turn` shows that the turn is over.